Bugs reported by customers at Priya's company end up on the engineering team's board in Linear. As the support engineer who hands those bugs over, she wonders whether a Claude plugin for support teams assumes that everyone uses Jira.

The Customer Support plugin in anthropics/knowledge-work-plugins covers this with its project tracker category, whose placeholder in the plugin's files is `~~project tracker`. The included server is Atlassian (Jira/Confluence). Linear and Asana are the other options listed.

So Atlassian is the server that comes with the plugin, but Priya is not tied to it. The plugin is tool-agnostic, meaning its workflows refer to categories rather than specific products, and any MCP server in a category works alongside what `.mcp.json` pre-configures. When she connects an MCP server for Linear, `~~project tracker` means Linear.